**How long are the monitoring, QA and data handling sections supposed to be when the clinical-trial-protocol skill drafts them?**

The clinical-trial-protocol skill in Anthropic's anthropics/life-sciences GitHub repository covers these in its Step 4 reference file, `04-protocol-operations.md`. That file tells Claude to draft Section 10.7 Clinical Monitoring at about 40 lines, Section 10.8 Quality Assurance and Quality Control at about 40 lines, and Section 10.9 Data Handling and Record Keeping at about 60 lines. All three belong to Section 10 of the protocol, Supporting Documentation and Operational Considerations. Data handling is the longest of the three, and it covers electronic data capture, source documentation, data security and records retention.